**Our cloud has security groups. Where should I restrict who can connect to the self-hosted Agent Proxy VM?**

Put the inbound rules for Claude Code's self-hosted Agent Proxy (public beta) in the cloud's network firewall or security groups whenever your cloud offers them. The listener, which is the port runners connect to (8443 in the examples), should accept traffic only from your runners' network or from a TLS terminator in front of it.

After you write the rules, review the ones that already exist. Check that no broad internal rule opens the listener, because such a rule would let in machines your new rules were meant to exclude. This advice covers a proxy on a VM; a proxy in a Kubernetes pod has its own network access setup.